To keep logs small, a developer at a trivia-night hosting app discards the output of any job that exits cleanly. For `axt-verify`, Anthropic's verifier for the Access Transparency transparency log on Claude Platform (beta), that throws away something worth reading.

Exit status `0` means nothing failed. Not-logged events, which were served without a `transparency_log_leaf_index`, are reported and do not fail the run. In `run`, pending events (not yet covered by a signed checkpoint) are likewise only reported.

An event lacks the index only while the organization is not enrolled in Access Transparency, or when it was recorded before the organization's log was created. One dated after the log's creation, inside a period of enrollment, is not expected. Keep the summary or the `--json` output and review the not-logged list instead of relying on the exit status alone.